**Q: I've built a few RAG pipelines and only pass a handful of chunks to Claude. Does adding context before embedding help the top of the ranking, or only deeper lists?**

It helped at every depth tested, and most at the top. The Claude Cookbook contextual retrieval guide (September 13, 2024) reported that adding context to each chunk before embedding reduced retrieval failures by about 30-40% across all k values in its codebase evaluation (k of 5, 10 and 20). Pass@k checks whether the correct document is among the first k results. The improvement was most pronounced at Pass@5, where precision matters most. That suggests contextualized chunks are retrieved more often and also rank higher when they are relevant.